**How many extra API calls should I plan for with Claude's threshold compaction? I figured one summarize request each time the history gets big.**

Plan for zero extra calls. Threshold compaction (beta, header `compact-2026-01-12`) has no summarization request of its own. The token threshold is a setting that travels on your ordinary Messages API requests, the same ones that carry user turns. Once the input tokens reach that threshold, the API produces the summary partway through the request that hit it and then continues the response using the compacted context. From your code's point of view, you sent one normal request and got one response back, and that response happens to include a `compaction` block with the summary inside.